Accenture's Tokenomics research, dated September 2026, found that 42% of organizations relied on shared IT and finance accountability for AI. In those organizations no single owner was responsible for AI costs and outcomes. Anthropic cited the finding in its article "Deploying AI from pilot to production," published on September 14, 2026, which introduces a guide written with Accenture.